**Q: Coming from NetSuite, I figured M3 pulls in Claude for Manufacturing get filtered by subsidiary as well. True?**

Not quite. According to the Claude for Manufacturing plugin, Oracle NetSuite scopes data by subsidiary and location, while Infor M3 scopes by facility and warehouse. The M3 company and division come from the signed-in user.

The plugin requires two filters on every M3 pull. One is the facility and warehouses recorded under `### ERP scope` in the plant's profile, and the other is the date window. Its shared file `shared/erp-connectors.md` states the limit plainly: "Never an unfiltered search."